Netlify Skills is a plugin for Claude Code that appears on the Claude plugin marketplace. Its listing describes it as providing comprehensive knowledge of the Netlify platform directly in Claude Code. That knowledge comes as a set of skill references on subjects such as serverless functions, edge functions, Blobs object storage, the Image CDN, forms, configuration and the Netlify CLI, which Claude draws on when a user asks for help with a Netlify feature.